**Connecting Slack, Notion, Linear or GitHub to Claude**

Slack, Notion, Linear and GitHub have something in common: each is a cloud service that a person signs into. The same is true of a company's SaaS product. To give Claude access to any tool of this kind, the user picks a remote connector, which works over the web, rather than a desktop extension, which is intended for tools running on the user's own machine.